Organization discovery is a Claude feature for Team and Enterprise plans. When a person begins signing up for Claude with a work email address, organization discovery lets them find their company's existing organization and join it, so they don't have to create a separate personal account. Depending on how the organization is configured, the person either requests to join or is added automatically. Two conditions apply: an admin has to enable the feature first, and organizations with single sign-on (SSO) enabled can't use it.